**Q: I added our repository to a Claude project and asked it to summarize last week's pull requests and open issues. I assumed connecting GitHub meant it sees everything on the repo page. Did I set something up wrong?**

Your setup is probably fine. The GitHub integration in the Claude apps doesn't retrieve pull requests or issues at all, and it also leaves out commit history and repository metadata. Claude never sees those four things through this integration. What it does retrieve is file names, file contents, and branch content, so questions about how the code works are the ones it can answer from an added repository. If you want Claude to edit code, run commands, and open pull requests in your repository, the product for that is Claude Code.